**Per-call authorization in MCP programmatic tool calling**

Per-call authorization is a security rule for Model Context Protocol (MCP) programmatic tool calling (code mode), where a model's script calls tools from a sandbox through a broker. For spec purposes, that broker is still the MCP host. It should therefore apply to sandbox-originated calls the same human-in-the-loop confirmation policy it applies to direct tool calls. Approving the script does not grant blanket approval for every tool call the script makes at runtime, though a host may grant categorical approval and check each call against it.